**What is Rust Analyzer LSP in the Claude plugin marketplace?**

Rust Analyzer LSP is a plugin in the Claude plugin marketplace that connects the official Rust language server, rust-analyzer, to Claude Code. A language server is a program that analyzes source code and answers questions about it for an editor or tool, such as where a symbol is defined or what errors a file contains. With the plugin in place, Claude Code gets code intelligence and analysis for Rust projects. The marketplace listing sums it up in one line: "Rust language server for code intelligence and analysis".